# Review comments on a team's Claude Code plugin onboarding draft

The draft under review reads:

```text
1. Run the install command we sent you for our internal plugin.
2. Choose "Install for you (user scope)" so the whole team gets it.
3. VS Code users: type /plugins and click Install.
4. The plugin will then show up in your cloud sessions too.
```

**Line 1.** Claude Code adds only Anthropic's official marketplace, `claude-plugins-official`, automatically, and it does so the first time someone starts an interactive terminal session. Our internal plugin's command has a different name after the `@`, so readers must add that marketplace before installing.

**Line 2.** User scope gives one person the plugin in every project on their machine. The option for a team is **Install for all collaborators on this repository (project scope)**, which enables it for everyone who works in the repository. Each collaborator still runs `claude plugin install <name>@<marketplace> --scope project` once per clone. Mention the third option too: **Install for you, in this repo only (local scope)**.

**Line 3.** Add the missing detail. `/plugins` opens **Manage plugins**, the search is on the **Plugins** tab, and after **Install** the choices are **Install for you**, **Install for this project**, or **Install locally**. If that tab lists nothing, add `anthropics/claude-plugins-official` on the **Marketplaces** tab first.

**Line 4.** This is wrong. A plugin installed on a computer at user or local scope isn't available in cloud sessions. Readers add it to their claude.ai account at claude.ai/customize/plugins by picking a listed plugin, adding a marketplace, or uploading a plugin, then start a new session. On Team and Enterprise plans, an Owner controls which options they can use.